**Interview questions for an agent engineer: message threads, with model answers**

These questions concern message threads, a beta Claude API feature (header `message-threads-2026-08-12`). A create request stores a conversation, and each continue request names the previous response in `previous_message_id`.

**Your product wants two alternative replies to turn 12. Can both requests continue from the turn 11 response?**
No. A response `id` serves as `previous_message_id` one time, and a thread only grows at its end. I would continue the thread once and start the other branch with its own create request containing the full conversation. Editing an earlier message works the same way.

**A colleague includes the last three messages on each continue request "to be safe". What happens?**
The API doesn't check them against its stored conversation. They may end up in the conversation twice, or the request may return an error. The request should hold only what is new since the previous response.

**A response ends with `stop_reason: "pause_turn"`. What do you send?**
A continue request from that response's `id` with nothing in `messages`:

```json
{
  "messages": [],
  "thread": {"type": "continue", "previous_message_id": "<paused response id>"}
}
```

The fragment omits `model`, `max_tokens` and the other usual fields. I would not add a "please go on" `user` message, because the API rejects one during a pause.

**That request returns a 404 error. Now what?**
I replay: a new create request with `system`, `tools` and the whole conversation, with the paused response among the messages.

**Is that procedure universal?**
Not when the request enables Resumable Messages (beta). That feature has different steps after `max_tokens`, `server_timeout` or `pause_turn` stops.